Section 6(d) of the GNU General Public License v3.0 sets out one of the ways to convey object code. The conveyor offers access from a designated place, gratis or for a charge, and offers equivalent access to the Corresponding Source in the same way through the same place at no further charge. Corresponding Source means all the source code needed to generate, install, run (for an executable work) and modify the work. Recipients need not be required to copy it along with the object code. The THIRD_PARTY_NOTICES.md file of the anthropics/skills GitHub repository reproduces this license for FFmpeg 7.0.2.